**`service_account_impersonation_url` in the self-hosted Agent Proxy's credential file**

`service_account_impersonation_url` is a field that the Google Cloud credential file must contain when Claude Code's self-hosted Agent Proxy gets ID tokens with Workload Identity Federation. A role grant goes with it. For ID tokens with federation, and for service account impersonation, the source credentials or the federated principal need the Service Account Token Creator role on the service account.